**I assumed an artifact I install from Claude still opens inside the Claude window, just with a shortcut on my desktop. Have I got that right?**

That's mistaken. When you use Claude's "Install as app" feature to install an artifact as a Mac or Windows app, it gets its own icon and opens in a window of its own instead of inside Claude. You can also share the app with other people. Before the app can interact with your computer, it needs your permission, and you decide how much to allow. Anthropic announced the feature as a beta on November 24, 2026.